# Lab notebook: first MCP tunnel on a Windows laptop

Goal: bring up the Docker Compose quickstart for MCP tunnels on Claude Platform (research preview) from PowerShell, inside the `mcp-tunnel` directory.

**Entry 1, variables.** I set `$env:TUNNEL_DOMAIN` and `$env:TUNNEL_TOKEN` to the Domain and Token copied from the tunnel's **Connection** section in the Claude Console. The token's value lives in this shell. The Compose file names `TUNNEL_TOKEN` under the `environment` key of `cloudflared` and gives it no value.

**Entry 2, two kinds of here-string.** A here-string is PowerShell's multi-line literal. The proxy configuration refers to the domain variable and uses the double-quoted form:

```powershell
@"
listen_addr: ":8080"
tunnel_domain: $env:TUNNEL_DOMAIN
tls:
  cert_file: /data/tls.crt
  key_file: /data/tls.key
routes:
  echo: http://hello-mcp:9000
"@ | Set-Content -NoNewline -Encoding ascii -Path config/mcp-proxy.yaml
```

For `docker-compose.yaml` the form is single-quoted, opening with `@'` and closing with `'@`. It goes through the same `Set-Content -NoNewline -Encoding ascii` command.

**Entry 3, start and inspect.** PowerShell uses `Select-String` where macOS and Linux use `grep`.

```powershell
docker compose up -d
docker compose logs mcp-proxy | Select-String "route configured"
docker compose logs cloudflared | Select-String "Registered tunnel connection"
```

Both filters printed nothing on the first try. The containers need a few seconds to start, so I ran the two log commands again.

**Entry 4, counts.** The second run matched what a healthy stack shows. The proxy logged `route configured` once, for `echo`, its only route. The cloudflared log held four `Registered tunnel connection` lines.